A Claude API prompt made of fixed system context plus a closing block that differs per call, for instance a timestamp with the user's message, needs its cache breakpoint set by hand on the final fixed block. Letting the system choose does not work here, because it selects the last cacheable block, which is the one that keeps changing, so no request reads from the cache. The option that causes this is automatic caching, the single `cache_control` field at the top level of the request.